Route plans for a touring theater company are worked out on Claude Fable 5.2, and the developer wants a different model to field the crew's quick follow-up questions while still using the planner's reasoning. The candidates are Claude Opus 5.5, Claude Sonnet 5.6, Claude Sonnet 5.5, and Claude Haiku 5.5.

None of the four qualifies. They can't read thinking blocks, the reasoning that code resends to the Claude API, from any Claude Fable or Claude Mythos model at version 5.2, 5.1, or 5. The switch itself causes no error: the API drops those blocks for the request, doesn't bill them, and the new model answers without that reasoning.

If the follow-ups depend on it, stay on Fable 5.2, or move to Claude Mythos 5.2 or Claude Opus 5.6, both of which read Fable 5.2's blocks. Either way, send the complete conversation.